`/workspace` is the working directory that the example webhook handlers for self-hosted Claude Managed Agents workers (beta) use. Create it on the handler host before starting the handler, and give the user that runs the handler write access to it. In the Python SDK, the path goes to the worker through `workdir`:

```python
import os
import anthropic

client = anthropic.AsyncAnthropic(auth_token=os.environ["ANTHROPIC_ENVIRONMENT_KEY"])
worker = client.beta.environments.work.worker(workdir="/workspace")
```